Managed Agents support for streaming refusals has the status Beta and covers all models. A streaming refusal is a Claude response that a safety classifier stops for a possible policy violation; in Managed Agents the refused turn ends and the session goes idle. Two platforms carry this beta: the Claude API and Claude Platform on AWS. Amazon Bedrock, Amazon Bedrock (bedrock-runtime), the two Google Cloud offerings of Claude models and Microsoft Foundry have no Managed Agents listing for it.